**Is there a shorter way to allow all of our company's GitHub plugin marketplaces in Claude Code than listing each repo?**

Yes. In the policy lists `strictKnownMarketplaces` (the allowlist) and `blockedMarketplaces` (the blocklist), a `github` source can set `repo` to `owner/*`. It matches every repository under exactly that GitHub owner:

```json
{
  "strictKnownMarketplaces": [
    { "source": "github", "repo": "your-org/*" }
  ]
}
```

The wildcard requires Claude Code v2.1.223 or later. It's valid only in those two lists, so it can't be used to add marketplaces through `claude plugin marketplace add` or `extraKnownMarketplaces`. Note that an allowlist like this one, with no `{"source": "skills-dir"}` entry, also stops skills-directory plugins from loading.